Deleting a Claude Tag Bundle, or changing which connectors it includes, cannot be done with an API call. The place for either action is claude.ai. A Bundle is a named set of connectors, Plugins, repositories, credentials, and domains for Claude to use in Slack. A script that needs to create or edit one can use the Claude Tag API (Bundle creation there is in beta), and claude.ai supports creating and editing as well.